The only IT administrator at a small consultancy gets a ticket from the sales lead, who wants Claude connected to the firm's company and contact data. He expects to spend an afternoon registering an application and asks what the setup really involves.

For the ZoomInfo plugin, there is no developer app to set up. The user connects to the hosted ZoomInfo MCP server and signs in through the browser. MCP stands for Model Context Protocol.

Two conditions are worth checking before he closes the ticket. A ZoomInfo account is required for the plugin. The Claude products in which it works are Claude Code and Claude Cowork, so the sales lead should be using one of those. After signing in, the sales lead can describe a go-to-market outcome, and Claude selects the ZoomInfo skill and tools for it.